**`Running` means the tunnel pod is fine, doesn't it?**

*After a Helm upgrade of our Claude Enterprise MCP tunnel, the new pod is `Running` but never turns Ready, and the rollout hangs. Should I just wait?*

No. `Running` and not Ready is a stalled rollout, and it calls for two checks, not one.

First, find out why the tunnel client isn't connecting with its `doctor` diagnostic, and fix any check that fails:

```bash
kubectl -n mcp-tunnel exec <pod> -c tunnel-client -- \
  /tunnel-client doctor --config /etc/tunnel-client/config/tunnel-client-config.yaml
```

Second, check whether the tunnel is at capacity, which `doctor` won't reveal because it passes in that case. Do both soon, as the old pods serve only until they restart.